Claude Tag can use a tool such as an issue tracker or data warehouse for work that Claude starts on its own, when the tool is connected with Claude's own credentials. The connection is made after launch on the Claude Tag admin page at `claude.ai/admin-settings/claude-tag`, and no person's credentials are involved. This arrangement is known as access you give Claude, distinct from personal connectors, which serve one member's requests in a Slack channel.